A missing slash cost a pet-sitting marketplace its alerts. The URL it gave Anthropic ends in `/hooks`, and its web framework answers that path with a `301` to `/hooks/`.

Anthropic automatically disables an organization webhook endpoint (beta on the Claude API) in three cases: it returns a redirect (`3xx`), its URL resolves to a non-public IP address, or its deliveries keep failing. The fix is an Admin API update to `POST /v1/organizations/webhooks/{webhook_endpoint_id}`, sent with the `anthropic-beta: webhooks-2026-10-07` header, that sets the final URL and switches the endpoint on again:

```json
{
  "url": "https://example.com/hooks/",
  "state": "enabled"
}
```

Events that occurred while the endpoint was disabled were skipped and won't be sent later, so the marketplace also has to check its keys, buckets, or user profiles directly.